Brackets, quotes and braces fill the chat bubble of a language-practice app whenever its conversation partner answers. The developer takes the reply field from the Claude Managed Agents event stream and prints it as though it were a sentence.

That field is a list. In Managed Agents (beta, `anthropic-beta: managed-agents-2026-04-01`), the agent's output arrives in an event of type `agent.message`, and its `content` is an array of blocks. A text block has `"type":"text"` and keeps the words in `text`. On the server-sent events stream at `/v1/sessions/$SESSION_ID/events/stream`, it looks like this:

```
event: agent.message
data: {"type":"agent.message","id":"sevt_...","content":[{"type":"text","text":"I'll review..."}],"processed_at":"..."}
```

The fix is to parse the `data:` line as JSON, go through the `content` array, and display the `text` value of each block whose `type` is `text`.